**Claude Code's context strategies: compaction plus two memory systems**

Claude Code is a real-world example of layered context management. It uses compaction, which summarizes a long conversation so that work can continue, alongside two complementary memory systems for persistence across sessions. The first is CLAUDE.md files, which the user writes. The second is auto memory, which the model writes. Both are useful forms of memory for Claude Code, and the design shows that memory can take different shapes for the same agent.